**Does the Skills option in the Claude Console's agent builder only offer Anthropic's own skills? I was told custom ones weren't possible from the UI.**

That advice is wrong: both kinds can be attached. The Skills field in the Claude Console's visual builder for Claude Managed Agents attaches Anthropic skills or custom skills from your organization's library to the agent you are defining. Skills are configured separately from tools. The Tools field covers the pre-built agent toolset and MCP tools, while the Skills field is where skills are added to the agent definition. The Console agent builder is in beta on every model, and Managed Agents is in beta on the Claude API and Claude Platform on AWS.